`CitationCharLocation`, `CitationPageLocation`, `CitationContentBlockLocation` and `CitationsSearchResultLocation` are citation types in the Anthropic C# SDK, and each one exposes `CitedText`. They differ in the material Claude cited and in how they locate it.

| Type | Cited material | Location properties |
|---|---|---|
| `CitationCharLocation` | plain text documents | `StartCharIndex`, `EndCharIndex` |
| `CitationPageLocation` | PDFs | `StartPageNumber`, `EndPageNumber` |
| `CitationContentBlockLocation` | custom content documents | `StartBlockIndex`, `EndBlockIndex` |
| `CitationsSearchResultLocation` | `search_result` blocks | `Source` |